The four-step procedure for switching ranges on a Claude IP allowlist with the Admin API (beta) keeps old and new ranges listed together until the move is finished.

1. Add the new range and retain the old one.
2. Wait about 15 minutes, then confirm that the apps and traffic being moved work from the new range.
3. Move the traffic.
4. Remove the old range, sending that request from an address that stays on the list.

Test with the real apps in step 2. The IP allowlist endpoints pick up changes within seconds, so a successful call to them isn't proof.